Anthropic's cybersecurity solutions page, at claude.com/solutions/cybersecurity, opens under the heading "Defense at the pace threats now demand" with a claim about capability. It states that frontier AI models have surpassed all but the most skilled humans at finding and exploiting software vulnerabilities. The page adds a forecast: within months, Anthropic expects these capabilities to proliferate across AI models and become widely accessible to everyone, attackers included.